**Reference: the tools in the Midpage Legal Research plugin**

The Midpage Legal Research plugin for Claude, which appears in the Claude marketplace, provides six tools:

- `search`
- `getCaseDocument`
- `analyzeCaseDocument`
- `analyzeCaseDocket`
- `searchLaws`
- `analyzeLaw`

The names follow a visible pattern. Two begin with "search" (`search` and `searchLaws`), three begin with "analyze" (`analyzeCaseDocument`, `analyzeCaseDocket` and `analyzeLaw`), and one begins with "get" (`getCaseDocument`). Three contain the word "Case", and two refer to law or laws.

**Materials within reach.** The plugin's marketplace summary reads: "Research US case law, statutes, and regulations, plus live dockets from federal and state courts." Agency guidance is also among the materials that Midpage connects Claude to. On the docket side, users can review PACER and state court dockets and filings. A docket is a court's record of the filings and proceedings in a case.

**Jurisdictions.** Research through the plugin extends to federal law and to state law, and it includes identifying the standards that govern a legal question.

**Intended work.** Midpage Legal Research is aimed at legal research and litigation work in US law.

**Requirement.** Using the plugin and its six tools depends on having a Midpage account.